Back from lunch, Jonas, a contract web developer, wants Claude to pick up the migration it began that morning in a Slack thread. In Claude Code he would reach for `--continue` or `/resume`, and he can't see where either would go.

Claude Tag, Anthropic's Slack app, has no `--continue` or `/resume` to run. Tagging `@Claude` in a thread with a task starts a session, and each reply in that same thread continues it. Jonas opens the morning's thread and writes his next instruction there:

```text
Now migrate the remaining two tables.
```

Where he replies matters. A session stays attached to the thread it started in, and each thread is its own session, so tagging `@Claude` in a new thread would start a separate session, not extend the migration work.